**Q: I've never signed up for Claude. Has Anthropic published anything for people like me about personal data and training?**

It has. With its December 17, 2024 Privacy Policy update, Anthropic published a Notice on Model Training, which it updated and renamed the Non-User Privacy Policy in 2025. The notice explained how Anthropic's large language models are trained and how personal data obtained from third-party sources may be used in that process. It also described how personal data of people who are not registered users may incidentally be processed as part of Anthropic's services, and what privacy rights those people may have regarding their data. Look for it under the newer name, Non-User Privacy Policy.